A platform team runs its own model gateway on a non-standard port. After they roll out Claude Desktop on third-party (3P), the app can't reach the gateway from the office network. The firewall template they reused opens every approved hostname on port 443 and nothing else.

The template assumes too much. Port 443 is the default for hosts that Anthropic's documentation spells out, but URLs that an admin configures, such as `inferenceGatewayBaseUrl` or `otlpEndpoint`, can name another port. The `otlpEndpoint` URL can also use plain `http://`, so an HTTPS-only rule may not cover it.

To find these cases, the team exports the allowlist from the **Egress** section of the in-app configuration window. An entry of this kind appears there as `host:port`. The team then allows that exact host and port on the perimeter firewall and checks which scheme `otlpEndpoint` uses.